**Our identity provider puts its own issuer on the redirect after login. Does that affect how we set up OAuth through a Claude Enterprise MCP tunnel?**

It decides the method. An authorization server that adds its issuer to the post-sign-in redirect, as Keycloak does, calls for Tunnel OAuth configuration, the connector setting that holds the OAuth URLs. Don't use split metadata, which lists separate browser and tunnel hostnames in the metadata documents.

Three other situations lead to the same choice, concerning the authorization server's metadata and the MCP server's `/.well-known/oauth-protected-resource`:

- Clients on your own network read either document to sign in.
- You can't edit both documents.
- You prefer no tunnel hostnames in them.

Tunnel OAuth configuration needs a new connector, so connected members must connect again.